**Who can skip the 30-day retention rule on Claude Opus 5.6?**

*Our organization is on Legacy ZDR. I figured that exempts us automatically.*

Don't assume so. Claude Opus 5.6 requires 30-day data retention, and the only exception is for organizations eligible to use this model with zero data retention (ZDR). An organization on Legacy ZDR should check whether it needs to turn on retention, and do that check before switching. The same advice applies to anyone using Claude through a cloud platform.

Working Claude Opus 5.5 traffic proves nothing here, because Claude Opus 5.5 has no retention requirement. A setup that runs cleanly on it can have requests rejected once they target Claude Opus 5.6.